Milestones, environments, suites, plans, runs and test cases are the six things that one Claude marketplace plugin says its users can manage within the Qase Test Management Platform. That plugin is Qase Test Management, which is presented on its marketplace page as an integration with the Qase platform. The list of manageable items is the listing's own claim about the plugin's scope.